Two engineers at a craft brewery are writing one runbook for connecting Claude to their batch-tracking MCP server. One cluster has federated identity and the other uses hand-made credentials, so they expect to document two sets of Helm commands.

One set is enough. The MCP tunnel chart for Claude Platform, a research preview feature, lives at `oci://us-docker.pkg.dev/anthropic-public-registry/charts/mcp-tunnel`, and the three Helm steps are the same with or without programmatic access: fetch the defaults, render the manifests for review, then install. Each command pins `--version 2.1.0`.

```bash
helm show values \
  oci://us-docker.pkg.dev/anthropic-public-registry/charts/mcp-tunnel \
  --version 2.1.0 > values.yaml

helm template mcp-tunnel \
  oci://us-docker.pkg.dev/anthropic-public-registry/charts/mcp-tunnel \
  --version 2.1.0 \
  -n mcp-tunnel \
  -f values.yaml > rendered.yaml

helm install mcp-tunnel \
  oci://us-docker.pkg.dev/anthropic-public-registry/charts/mcp-tunnel \
  --version 2.1.0 \
  --namespace mcp-tunnel --create-namespace \
  -f values.yaml
```

They edit `values.yaml` after the first command, and its contents differ between the two clusters. They read `rendered.yaml` before running the last one.